# Design note: an admin command-line tool on Anthropic's Go SDK

The tool has two command groups, `agents` and `academy`, and each subcommand maps to one method of anthropic-sdk-go.

**Agent commands depend on beta methods.** The agent methods sit under `client.Beta.Agents`. The `client.Beta` namespace also holds `Models`, `Messages` and `Messages.Batches`, and its parameter and response types start with `Beta`. If the tool later sends messages, it must choose between two sets of types for the same POST /v1/messages path: `client.Beta.Messages.New` works with `anthropic.BetaMessageNewParams` and `*anthropic.BetaMessage`, and `client.Messages.New` works with `anthropic.MessageNewParams` and `*anthropic.Message`.

| Subcommand | Method | Params type | Request |
|---|---|---|---|
| `agents create` | `New` | `anthropic.BetaAgentNewParams` | POST /v1/agents |
| `agents show` | `Get` | `anthropic.BetaAgentGetParams` | GET /v1/agents/{agent_id} |
| `agents edit` | `Update` | `anthropic.BetaAgentUpdateParams` | POST /v1/agents/{agent_id} |
| `agents archive` | `Archive` | `anthropic.BetaAgentArchiveParams` | POST /v1/agents/{agent_id}/archive |
| `agents list` | `List` | `anthropic.BetaAgentListParams` | GET /v1/agents |

The first four methods return `*anthropic.BetaManagedAgentsAgent`, so one print function serves them. The tool has no `agents delete` subcommand, since `client.Beta.Agents` provides `Archive` and lacks `Delete`.

**The academy group has one command.** `academy enrollments` calls `client.Organization.Academy.Enrollments.List` with `anthropic.OrganizationAcademyEnrollmentListParams`, which sends GET /v1/organizations/academy/enrollments. Academy enrollments have no other method to wrap.

**Pagination helper.** The two list calls return `*pagination.PageCursor[anthropic.BetaManagedAgentsAgent]` and `*pagination.PageCursor[anthropic.AcademyEnrollment]`, so a generic helper over `PageCursor` covers both. It would also accept the lists of telemetry destinations and their workspaces. It would not accept `client.Beta.Models.List` or `client.Beta.Messages.Batches.List`, which return `*pagination.Page[...]`.